Over the past year, Marcus's landscaping company paid a dozen freelance crew members, some through PayPal and some through Stripe. He needs to know who should get a year-end form, and separately how much tax to send in this quarter.

Anthropic's Small Business plugin handles both jobs through the tax-season-organizer skill, which has two modes covering US federal tax. The first calculates quarterly estimated tax from year-to-date net income in the ledger, meaning the business's accounting software. The second is year-end 1099 prep: it scans the ledger, PayPal and Stripe for contractors paid USD 600 or more. From that scan it compiles a 1099-NEC candidate list and an action list of records missing a W-9 form or an EIN (a tax ID number). Both outputs are prep material for Marcus's accountant and do not count as tax advice.